**I run Claude Code with an API key from our Claude Console. It's Anthropic's own key with no third-party cloud involved, so shouldn't our company's HIPAA configuration carry over?**

It doesn't. Claude Code sessions that use a Claude Console API key, or federation credentials, are not eligible for the HIPAA configuration. Those sessions belong to a Claude Console organization, which has its own agreement and its own settings.

The HIPAA configuration takes effect only when you sign in with a Claude Enterprise account and Claude Code connects directly to the Claude API. You can keep using Claude Code with the Console key, but the configuration isn't applied to that session. For whether your Business Associate Agreement (BAA) covers it, see Anthropic's support article "Unified Claude Coverage for HIPAA customers."